**Q: I want my sync job to delete every Claude plugin it didn't create itself, to keep things clean. Safe enough?**

No. Anthropic's Claude API documentation warns against deleting a Plugin only because your pipeline did not create it, since a member or an administrator might have added it in claude.ai. The beta Delete Plugin endpoint is permanent:

```
DELETE /v1/organizations/plugins/{plugin_id}
```

It removes the Plugin and every version the Plugin holds, exactly as when an administrator deletes it in claude.ai. Its reach also extends beyond organization-owned Plugins. The Plugin being deleted may belong to the organization or to a member, including a member who has since left the organization.